Inside a freshly extracted server package, the maintainer of a city council's meeting-summary agent finds a change log with its own upgrade instructions. Should those be followed, or is the file safe to ignore?

Neither, for self-hosted Claude Managed Agents. The `CHANGELOG.md` in the new archive is worth reading because it lists the less common changes. The maintainer reads the entry for each release later than the installed one and looks in particular for security fixes that call for replacing keys.

The upgrade steps in that file are the part to set aside. Anthropic's documented upgrade procedure for Kubernetes or Docker Compose is used in place of the changelog's. In practice, the changelog tells the maintainer what else changed and whether any keys need replacing, while the documented procedure sets the order of the work.